Priya, a marketing coordinator, wants to throw fifty bad slogan ideas at Claude without the session cluttering her history or resurfacing when Claude later looks through old conversations. An incognito chat fits. It is a temporary conversation that isn't saved to chat history, and Claude doesn't pull information from it when searching previous chats.

To open one, she starts a new chat outside of a project and clicks the ghost icon in the upper right corner. Incognito chats are available to all Claude users, on Free, Pro, Max, Ultra, Team, and Enterprise plans. If Priya's account is on a Team or Enterprise plan, her incognito chats are still included in standard data exports and follow her organization's data retention policies.